**`enrolled`, `in_progress`, `completed` and `withdrawn`**

These four values appear in `status.type` on Claude Academy enrollments read through the Admin API.

| Value | Meaning |
| --- | --- |
| `enrolled` | Signed up, with no lesson started and no quiz taken on Claude Academy |
| `in_progress` | Has begun a lesson or taken a quiz |
| `completed` | Finished the course; this status is final |
| `withdrawn` | Left the course |

The set can grow, because Anthropic can add statuses. Handle any value that your code doesn't recognize as not completed.